Suppose an engineering lead agent in Claude Managed Agents (beta) should delegate only to a reviewer, to version 4 of a test writer and to copies of itself, with workflow runs using the reviewer. That restriction comes from listing those agents and turning off agents that the coordinator would define on its own. The Python SDK expresses it through the `multiagent` argument of `client.beta.agents.create()`:

```python
team = {
    "type": "multiagent_20261001",
    "subagents": {
        "type": "enabled",
        "predefined_agents": [reviewer.id,
                              {"type": "agent", "id": test_writer.id, "version": 4},
                              {"type": "self"}],
        "inline_agents": {"type": "disabled"},
    },
    "workflows": {"type": "enabled", "predefined_agents": [reviewer.id],
                  "inline_agents": {"type": "disabled"}},
}
orchestrator = client.beta.agents.create(
    name="Engineering lead", model="claude-opus-5-6",
    system="Coordinate engineering work. Start a workflow run for changes across many files.",
    tools=[{"type": "agent_toolset_20260401"}], multiagent=team,
)
```